**Talking to a Managed Agents agent while tool calls are unanswered**

A developer may want to give a Claude Managed Agents agent new instructions while a tool call still waits on the client. Sessions created with async tools allow this at `requires_action` through an ordinary `user.message`, optionally followed by a `system.message`. In the Python SDK:

```python
message = {"type": "user.message", "content": [{"type": "text", "text": "Deploy main to staging."}]}
client.beta.sessions.events.send(session.id, events=[message])
```

The waiting call still needs its own answer, except after some stops, and the agent may respond on either side of that call ending. Expect a 400 if the request also carries a `user.interrupt`, if it is a `user.define_outcome` at `requires_action`, or if the session has reached its budget.